**What is Hermoso Social Scheduler? I saw the name in the Claude marketplace and can't tell what it's for.**

Hermoso Social Scheduler is a plugin listed in the Claude marketplace for managing your own social posting. It does three things. It publishes and schedules your own posts to accounts that you have connected, it lets you see what is queued (the posts waiting to go out), and it lets you see which posts performed. The listing frames the scope around your own posts and your own connected accounts. So if you want to line up a post for later, check what is already waiting, or look back at which posts did well, those are the jobs Hermoso Social Scheduler is described as handling.